The head of IT at a publishing house is told to pause Claude in Slack completely while the company reorganizes its workspaces: no channel replies and no private chats. He starts switching channels off one by one, but staff can still message Claude directly.

Claude Tag, the product that runs `@Claude` in Slack, has one control for this. **Enable Claude Tag in Slack** sits at the top of the Claude Tag admin settings at `claude.ai/admin-settings/claude-tag`. When it's off, Claude is off in every channel and in direct messages.

The narrower switches don't reach that far. With **Enable Claude Tag in this workspace**, **Enable Claude Tag in this channel**, or **Respond in all channels** turned off, direct messages from members who have connected a Claude account are unaffected.